An app on Claude Sonnet 4.6 that hand-sets its thinking budget still gets its requests accepted by the Claude API, and the same goes for Claude Opus 4.6 and Claude Mythos Preview. There are two reasons to consider changing it anyway. The manual-budget mode, called extended thinking, is deprecated on the Claude 4.6 models. Anthropic's evaluations also show reliably better performance from adaptive thinking, where the model decides when and how much to think. The two settings, as Python SDK arguments:

```python
# Extended thinking: accepted, deprecated on Claude 4.6 models
thinking={"type": "enabled", "budget_tokens": 10000}

# Adaptive thinking
thinking={"type": "adaptive"}
```